Available is the status of parallel tool use in the Messages API on every platform that lists the feature, and the coverage is all models. Parallel tool use means Claude can call multiple tools in a single response. The platforms are:

- Claude API
- Claude Platform on AWS
- Claude Models on Google Cloud (Anthropic managed)
- Claude Models on Google Cloud (Google managed)
- Amazon Bedrock
- Amazon Bedrock (bedrock-runtime)
- Microsoft Foundry